**Q: Managed Agents advisor: what's the exact setting, and where does it live?**

It lives in the agent's `multiagent` block. In Claude Managed Agents, an advisor (a model that the session consults mid-turn for guidance) is part of the agent's configuration rather than a tool definition. Add this entry to the block, replacing `...` with the advisor model:

```
"advisor": {"type": "enabled", "model": ...}
```

The `type` is `"enabled"`, and `model` names the model that gives the advice. Leave out `max_uses`, `max_tokens` and `caching`: the Managed Agents setting takes none of them, even though the Messages API's `advisor_20260301` tool has such options. Advisor support on Managed Agents is in beta.